**Q: New to Anthropic's SDK. I typed `client.plugins` in Python hoping to reach our Claude Enterprise plugins. What should I be typing?**

Go through the organization namespace. The Plugins API endpoints are exposed under `client.organization`:

```python
client = anthropic.Anthropic()

plugins = client.organization.plugins.list(owner_type="organization", limit=20)

for plugin in plugins:
    print(f"{plugin.id}: {plugin.name}")
```

No key appears in that code because Anthropic's examples read the Enterprise Admin API key from the `ANTHROPIC_API_KEY` environment variable.

Spelling varies by language: C# and Go capitalize it as `client.Organization`, Java and Rust call it as `client.organization()`, and PHP writes `$client->organization`. In a terminal, the `ant` CLI groups the same endpoints under `ant organization`.